**Checking the platform before designing around stored files**

During planning for a hotel chain's concierge bot, an engineer proposes storing each property guide once and pointing to it by ID in every request. The company hasn't yet decided whether to reach Claude through Amazon Bedrock, Google Vertex AI or the Claude API.

The proposal describes the Claude Platform Files API: upload a file, then reference its `file_id` in Messages API content blocks. That API is not available on Amazon Bedrock or Google Vertex AI. On either platform, neither the upload nor the reference is possible, so Python code like this can't be used there:

```python
from pathlib import Path

uploaded = client.files.upload(file=Path("property_guide.pdf"))
block = {"type": "document",
         "source": {"type": "file", "file_id": uploaded.id}}
```

The platform decision therefore comes before the design. Choosing Bedrock or Vertex AI means the bot can't depend on `client.files` or on sources of type `"file"`.